Before a PHP project can create Claude Managed Agents environments, agents or sessions, it has to install the SDK that supplies those calls. The setup uses Composer and requires two packages at once: Anthropic's PHP SDK and Guzzle. Running `composer require "anthropic-ai/sdk" "guzzlehttp/guzzle"` installs the pair, with `anthropic-ai/sdk` naming the SDK and `guzzlehttp/guzzle` naming Guzzle.